**Asking a question while Claude Code is busy**

Suppose Claude Code is midway through a task and you wonder what the retry logic does. There is no need to stop Claude to find out. You can send a one-turn question that draws on the entire conversation so far, provided that answering it requires no tool calls, since none are made. The command that does this is `/btw`, which is built into Claude Code:

```
> /btw what does the retry logic do?
```